Every Monday, Derek loses part of his morning assembling numbers for a meeting. He runs operations for a pet toy brand, and a simple question about how fulfillment is going means logging in somewhere, setting up a report and hopping between programs.

The ShipBob connector for Claude is aimed at that routine. According to ShipBob's listing in the Claude marketplace, it lets merchants manage and get answers about their fulfillment operations in seconds, without opening a dashboard. The listing makes two further claims: a merchant can ask questions and get back the data they would otherwise build a report for, and can manage orders and inventory without switching tools.

This works because the connector gives Claude live access to orders, inventory, products and shipments on the merchant's ShipBob account. After adding it with "Add to Claude", Derek would put his question to Claude in a prompt.